An engineer at a game studio, Kenji, can create API keys and see costs in the Claude Console, yet when an agent run goes wrong he can't inspect its trace or download files. He assumes something is broken and starts asking a colleague to look things up for him.

The likely explanation is his role. The Claude Console has two similar roles, Limited Developer and Developer. Both can use the playground and Claude Code, manage API keys and webhook endpoints, view usage and cost data, manage vaults and credentials, and view MCP tunnels. Developer adds exactly two permissions on top: viewing session traces and downloading files. If Kenji holds Limited Developer, the fix is to ask an Admin, who manages role assignments, to change him to Developer.